Bundle instruction changes in Claude Tag leave sessions in progress untouched. A Bundle is a named set of access with optional instructions for Claude, and all the Slack channels and workspaces it is attached to share those instructions. After an update through the Claude Tag API (beta, Claude Enterprise organizations only), the new text goes only to sessions that start later. The cutoff is the same in each place where the Bundle is attached.